**`shell: powershell` and exit code 1 in Claude Code skills**

The `shell: powershell` frontmatter key in a Claude Code skill runs injected commands (`` !`<command>` `` placeholders) through the PowerShell tool when that tool is enabled. It also changes which commands may exit with code 1 without aborting the invocation. The PowerShell set differs from the one for the default `bash` shell: it includes `grep` and `git diff`, but it doesn't include `find` or `diff`.

```yaml
---
shell: powershell
---
```